**Helper agents without files to copy**

Lena first built her helper agents while working interactively in the Claude Code CLI, as Markdown files in a project folder. Now she is packaging a Python service for a catering company and has written a script that copies those files into every deployment.

Subagents, the specialists that a main agent delegates to, can be defined in two ways. The `.claude/agents/*.md` files are the filesystem-based path for interactive Claude Code CLI workflows. A Claude Agent SDK application that ships as code has a more natural fit in the programmatic `agents=` parameter of `ClaudeAgentOptions`, because it has no filesystem dependency.

```python
from claude_agent_sdk import AgentDefinition

approver = AgentDefinition(
    description="Approves expenses under policy limits.",
    prompt="You approve expense submissions that are within policy.",
    tools=["mcp__expense__check_policy"],
)
options = ClaudeAgentOptions(
    mcp_servers={"expense": policy_server},  # her in-process MCP server
    allowed_tools=["Agent", "mcp__expense__check_policy"],
    agents={"approver": approver},
)
```

With the definitions in Python, Lena can delete her copy script.